**The `Claude-3p` and `LocalCache` folders in a Windows package change**

`C:\Users\<user>\AppData\Local\Claude-3p` and `C:\Users\<user>\AppData\Local\Packages\Claude_pzs8sxrjxfjjc\LocalCache` are the two folders that can hold a user's conversations and settings for Claude Desktop on third-party (3P) on Windows. An administrator who is about to change the app's package, such as swapping the standard package for the offline one, copies both as a precaution. The backup covers every user of the device, and it includes each folder only where that folder exists.